**Q: I stopped getting spend alert emails for one of our workspaces. Is there a log of changes to who receives them?**

There is. The Compliance API activity feed, `GET /v1/compliance/activities`, records a `workspace_spend_limit_alert_emails_updated` activity when the recipients of spend limit alert emails are updated for a workspace.

The activity has an optional `alert_emails` field, an array of strings, and an optional `workspace_id` string. Either one can be null or left out. It also carries an `actor` and an optional `created_at`, which help you place the change. Filter for this type with the `activity_types[]` query parameter, then look at the entries whose `workspace_id` matches the workspace in question.